Existing AWS credentials, whether from SSO, a role, environment keys or `AWS_PROFILE`, can authenticate the `ant` CLI to Claude Platform on AWS. The CLI takes what the AWS default credential chain turns up, SigV4-signs each request and sends it to the AWS gateway, for `ant apply` as for any other command. The minimum version is 1.42.0, with a later one for `ant apply`. Enable this by passing `--aws-region` and `--aws-workspace-id`, or by setting `AWS_REGION` and `ANTHROPIC_AWS_WORKSPACE_ID`.

```sh
ant --aws-region "your-region" --aws-workspace-id "your-workspace-id" models list
```